# What a Confirmation Does and Does Not Finish

Tool calls in Claude Managed Agents (beta) reach a Rust SDK client as stream events, each with an optional `evaluated_permission` of type `BetaManagedAgentsAgentEvaluatedPermission`. The value `Ask` means that the call is paused until the client approves or rejects it, which can happen under the `auto` permission policy. The answer is the same event for every kind of call:

```rust
// Decision is BetaManagedAgentsUserToolConfirmationResult
let decision = if allowed { Decision::Allow } else { Decision::Deny };
let reply = BetaManagedAgentsEventParams::user_tool_confirmation(&call.id, decision);
```

What follows the answer depends on the event type.

For `AgentToolUse` and `AgentMcpToolUse` (a call to a tool on an MCP server), sending the confirmation is the client's whole response to the paused call.

`AgentCustomToolUse` involves a second stage, because custom tools execute in your own client. Having sent `Allow`, the client keeps the call in a map keyed by its ID and waits. The server echoes the confirmation as a `UserToolConfirmation` event, and only when that echo has a matching `tool_use_id` and a `result` of `Allow` does the client run the tool.

Two custom tool cases involve no confirmation and no execution. With `Deny`, the server answers the call, so the client sends nothing. With a missing permission, or a value other than `Allow`, `Ask` and `Deny`, the client must not run the tool; the event loop returns `anthropic::Error::other(...)` describing the problem, and the session remains open.

Wherever a confirmation is sent, `allowed` should come from a person or from a rule that you wrote. An unattended run denies, and no client should allow every paused call.